# How Slash Commands Work with Other Plugin Components

A Claude Code slash command is a Markdown file holding a prompt that Claude executes when a user invokes it. The command-development skill, part of the plugin-dev plugin in the GitHub repository anthropics/claude-plugins-official, teaches that a command need not act alone. It can integrate with three other kinds of plugin component, namely agents, skills and hooks, to build what the skill calls powerful workflows. Each kind is reached in a different way.

**Agents** are launched for complex tasks. The command names the agent in its prompt, as in this line, where `@$1` is a file reference to the first argument:

```markdown
Initiate comprehensive review of @$1 using the code-reviewer agent.
```

The agent must exist in the `plugin/agents/` directory. According to the skill, Claude uses the Task tool to launch it.

**Skills** supply specialized knowledge. Mentioning a skill's name in the command triggers its invocation, as in "Use the api-docs-standards skill". The skill must exist in the `plugin/skills/` directory, and the command should document the skill's purpose and explain what it provides.

**Hooks** execute automatically on tool events. A command coordinates with them in three ways: it can prepare state for hooks to process, it should document the hook behavior that is expected, and it should guide Claude on interpreting the hook's output.

The contrast among the three lies in what sets them off. Agents and skills come into play because the command's text names them, while hooks run by themselves when a tool event occurs.